A museum's volunteer developer, Arjun, parses an agent's prose replies with regular expressions to get donor names and emails. It breaks often, and he can't tell a bad run from a good one.

Structured outputs in the Python Claude Agent SDK replace the parsing: he supplies a JSON Schema via `output_format` and examines the `ResultMessage`. The loop sits in `try/except` because a single-shot `query()` raises after yielding an error result.

```python
import asyncio
from claude_agent_sdk import query, ClaudeAgentOptions, ResultMessage

schema = {
    "type": "object",
    "properties": {"name": {"type": "string"}, "email": {"type": "string"}},
    "required": ["name"],
}

async def main():
    try:
        async for message in query(
            prompt="Extract contact info from the document",
            options=ClaudeAgentOptions(
                output_format={"type": "json_schema", "schema": schema}
            ),
        ):
            if isinstance(message, ResultMessage):
                if (
                    message.subtype == "success"
                    and not message.is_error
                    and message.structured_output
                ):
                    print(message.structured_output)
                elif message.subtype == "error_max_structured_output_retries":
                    print("No valid output after retries")
                else:
                    print("Error, or no structured output")
    except Exception as error:
        print(f"Session ended with an error: {error}")

asyncio.run(main())
```

The `else` catches remaining errors and runs that returned no data.